**Silence from the EFS webhook**

A quiet webhook endpoint doesn't prove that customers' Enterprise Frontier Safeguards (EFS) status is unchanged on Claude Platform. The endpoint may have been disabled or unregistered when a change happened, or the final delivery retry may have failed. Nothing is sent when a user profile is deleted, when a profile without EFS approval is declined, or when marking a customer sets the status to `pending`. A scheduled check covers these gaps in the `user_profile.program_status_updated` event.